`ListAutomatedEvaluations` is the operation ID of a Zoom Quality Management API endpoint whose summary reads "List automated evaluations". It is one of three operations under the Evaluations tag, as recorded in the Zoom plugin's `quality-management.md` reference in Anthropic's knowledge-work-plugins repository. The method and path are:

```
GET /qm/automated_evaluations
```